A university lab technician named Tomasz wants to compare several outside services for turning recorded seminar audio into text and analysis. He needs to know where each service's key belongs before he tries them.

The Zoom plugin in the anthropics/knowledge-work-plugins repository includes an example of connecting RTMS, Zoom's feed of meeting audio and transcript data, to AI services. It lists four environment variables for those services' keys:

```bash
# AI Services
OPENAI_API_KEY=sk-...
DEEPGRAM_API_KEY=...
ASSEMBLYAI_API_KEY=...

# OpenRouter (free models)
OPENROUTER_API_KEY=sk-or-...
```

`OPENAI_API_KEY`, `DEEPGRAM_API_KEY` and `ASSEMBLYAI_API_KEY` hold the keys for OpenAI, Deepgram and AssemblyAI. `OPENROUTER_API_KEY` is listed for OpenRouter's free models. The example code reads such keys from the environment, as in its Deepgram setup:

```javascript
const deepgram = createClient(process.env.DEEPGRAM_API_KEY);
```

Tomasz fills in the value for each service he plans to test.